**Handling fabrication and overloaded prompts**

Made-up information has a simple countermeasure: tell the AI outright that it may answer "I don't know" when it is uncertain. Unreliable output caused by an overly complex task calls for prompt chaining instead, which divides the work into sequential steps with separate prompts, each responsible for doing a single thing well. This pair of recommendations appears in Anthropic's guide "Best practices for prompt engineering for 2026," dated November 10, 2025.